Taking action on a customer's problem, rather than just telling the customer to self-serve, is a stated aim of the AI agents from Lorikeet. In its Claude marketplace listing, Lorikeet claims the agents rest on a unique architecture focused on flexibility and "the ability to take actions to solve customers' problems (not just tell them to self serve) in the most challenging circumstances."